An audit that leaves a StoreConnect storefront or theme untouched is offered by one of the agents in the Claude marketplace plugin StoreConnect Agent Skills. The work is read-only and happens in a separate context, findings are checked against source, and the `storeconnect-theme-review` skill is what it follows. This agent's name is `sc-theme-reviewer`.